The owner of a travel-booking site will approve a new prompt for its Claude itinerary planner if the pass rate improves by five points. The developer is ready to start paying for round after round of test runs on 25 trip requests, each run twice.

One comparison should come first. Repeatedly tuning an app against a graded test set, or eval, is called hill-climbing, and the `/claude-api build-eval` workflow says to put two numbers side by side beforehand: the improvement someone would act on and the eval's noise floor. For a pass rate, the floor is about `1/sqrt(n·reps)`, with n cases and reps repetitions each. Here it is about ±14 points against a five-point target. Cases and reps should be budgeted together now. Otherwise the site may pay for several rounds and only then learn that the eval couldn't have seen the win.